**Q: We want to stop sending Claude API traces to a vendor we trialed. Where are the controls, and is the cutoff instant?**

The cutoff isn't instant: deliveries stop within about a minute after you disable or delete an OpenTelemetry destination.

In the Claude Console, go to the OpenTelemetry settings page, make sure the **Workspace** filter shows **All**, and click the destination. On its page you can click **Disable** (and **Enable** later), or choose **Delete** in the **More actions** menu. The same page is where you edit settings and click **Save**, if you'd prefer to change the destination. Changing destinations takes the admin role in the organization.

The Claude API drops spans for a disabled destination and doesn't send them after you enable it. A disabled destination also still counts toward the limit of 10 per organization.